**Extended thinking in the Claude API: where it still fits**

Extended thinking is a Claude API setting that gives the model a fixed thinking budget. A request turns it on by setting `thinking.type` to `"enabled"` and supplying a token count in `budget_tokens`. It is a deprecated setting meant for earlier Claude models. Its replacement is adaptive thinking, where `thinking.type` is `"adaptive"`, Claude thinks when the request calls for it, and `output_config.effort` sets the depth.

A fixed budget is still the right choice on models where adaptive thinking isn't available. Claude Opus 4.5 and Claude Haiku 4.5 have only extended thinking, so requests to them keep `budget_tokens` until the application moves to a model with adaptive thinking.

Claude Opus 4.6 and Claude Sonnet 4.6 sit in the middle. Extended thinking is deprecated on them, but requests that use it still work. A team that has migrated to adaptive thinking on either model can therefore return to extended thinking by putting the budget back: `thinking.type` set to `"enabled"`, together with `budget_tokens`.

That return path ends with Claude 4.7. Claude 4.7 and later models, such as Claude Opus 5.6, answer a request containing `"enabled"` with a 400 error. Since they don't accept the setting at all, an application on one of these models has no rollback from adaptive thinking to extended thinking.